**I turned on live previews for my Managed Agents stream in Go. I figure I now need a map of string builders to stitch the deltas together?**

Skip the map, because the Go SDK does that assembly. Live previews deliver an agent's message in increments called deltas, once the stream is opened with `EventDeltas: []anthropic.BetaManagedAgentsDeltaType{"agent.message"}`. Declare an accumulator before your loop and feed it each event:

```go
var acc anthropic.BetaManagedAgentsEventAccumulator
for stream.Next() {
    event := stream.Current()
    acc.Accumulate(event)
    // On an event_delta, acc.AgentMessageText(event.EventID) is the text so far.
}
```

Call `acc.Accumulate(event)` on every event from the Claude Managed Agents session, including those that aren't deltas. When an `event_delta` arrives, `acc.AgentMessageText(event.EventID)` gives you the message text assembled up to that point.